**Does an incorporated vendor drop off the 1099 list?**

Not automatically. A vendor that is an Inc., a Corp., or an LLC taxed as a C or S corp generally needs no 1099-NEC, yet whether the exemption applies is a matter of judgment for the accountant. The payee therefore stays visible, with a note about the exemption and a flag asking the accountant to confirm. This handling of corporate payees is set out for Claude in `tax-season-organizer`, the tax preparation skill in Anthropic's small-business plugin.